# Asking Versus Listening: Reading Transcription State in the Zoom Video SDK for Web

An application built on the Zoom Video SDK for Web can learn about live transcription in two ways. It can call a getter method on the transcription client, the object returned by `client.getLiveTranscriptionClient()`, or it can subscribe to an event on `client`. The transcription guide in the Zoom plugin for Claude (anthropics/knowledge-work-plugins) shows both.

| Approach | Call or event | What it provides |
|---|---|---|
| Ask | `getLiveTranscriptionStatus()` | A status object with fields including `isLiveTranscriptionEnabled`, `captionLanguage` and `translatedSetting` |
| Ask | `getCurrentTranscriptionLanguage()`, `getCurrentTranslationLanguage()` | The languages currently in use |
| Ask | `getLatestTranscription()`, `getLatestTranslation()` | The most recent text |
| Ask | `getFullTranscriptionHistory()` | The full transcription history |
| Listen | `caption-status` | Caption status changes |

The status object and the `caption-status` payload use different field names, so code written for one does not read the other. The event payload has five fields:

- `autoCaption` indicates that auto-captioning is enabled.
- `language` is the caption language name.
- `lang` is the language code.
- `sessionLanguage` is the session's transcription language.
- `translationStarted` indicates that translation is active.

```javascript
const status = transcriptionClient.getLiveTranscriptionStatus();
console.log('Transcription enabled:', status.isLiveTranscriptionEnabled);

client.on('caption-status', (payload) => {
  console.log('Caption status:', payload);
});
```

Among the getters, the history call needs extra care. For large histories (100,000+ records), `getFullTranscriptionHistory()` may return a Promise instead of the records themselves. The guide tests the result before using it and passes the records to `displayHistory`, a display function that the application supplies:

```javascript
const history = transcriptionClient.getFullTranscriptionHistory();

if (history instanceof Promise) {
  const records = await history;
  displayHistory(records);
} else {
  displayHistory(history);
}
```